Cache control for prompt caching in the Claude API has had a placement rule since May 1, 2025: it must be specified directly in the parent `content` block of `tool_result` and `document.source`. One backward-compatible exception exists. If the API detects cache control on the last block in `tool_result.content` or `document.source.content`, it applies that cache control to the parent block automatically. On any other block inside those two fields, cache control results in a validation error.